**Default model and aliases in Claude Code versions**

The default model is the model that new Claude Code sessions start on, and aliases are short names such as `opus` and `sonnet` that resolve to specific models. Both the default and the alias targets are built into each Claude Code version. They can change when developers upgrade, and the change produces no error. In an organization that uses an LLM gateway to forward requests to a model provider, this can happen while the gateway's configuration remains exactly as it was.